**Q: New to the Claude Code VS Code extension. Where do browser permission requests show up, and will Claude always ask before clicking around in Chrome?**

When Claude Code asks before a browser action in a VS Code session, the prompt appears as a card in the chat panel. Whether it asks depends on your permission mode:

- **Manual and Accept edits modes**: if the session connected to your browser at start because Chrome's **Enabled by default** setting is on, Claude Code asks before most browser actions on a site you haven't allowed.
- **Auto and Bypass permissions modes**: Claude Code can run most browser actions without asking you.

So it won't always ask. In Auto or Bypass permissions mode, most actions can go ahead with no card.